Version 1.x of the Anthropic Python SDK is a new major version relative to the 0.x releases, and moving to it involves breaking changes. Those changes are documented in `MIGRATION.md`, which lives on the `main` branch of the `anthropics/anthropic-sdk-python` repository on GitHub. A developer who maintains Python code that calls the Claude API through a 0.x release can read that guide to learn what changes when the package crosses into 1.x.